**Handover note: CA behavior to know before you take over our Claude Enterprise MCP tunnel**

You are inheriting an MCP tunnel in Claude Enterprise that uses our own certificates. These are the points about the certificate authority (CA) that are easiest to misread from the upload result.

**An upload without an error is not a pass.** A CA can upload successfully and still fall short of a requirement. After any CA upload, also check each server certificate that we issue from that CA.

**The two wrong types of CA fail differently.** The tunnel needs a private, self-signed root, and two kinds of CA miss that requirement:

- A *publicly trusted root* is refused by Anthropic, so it never becomes the tunnel's CA.
- An *intermediate CA* uploads with no error. The problem appears afterward: when the tunnel has no other CA, every request fails.

So if someone reports that all requests are failing and insists that the upload was clean, find out what was uploaded. An intermediate CA standing alone on the tunnel is one possible cause, and the fix is to supply a private, self-signed root.

**"Active" has a precise meaning.** A CA is active on the tunnel when it has been added and has been neither revoked nor allowed to expire. Any server certificate that we issue has to be signed directly by an active CA. Three situations break that rule: the signing CA was never added to this tunnel, it was revoked, or it expired. A fourth is an indirect chain, in which our root signed an intermediate and the intermediate signed the server certificate. That certificate was not signed directly by the root, so the root being active doesn't help it.